`aws:SourceArn` and `aws:SourceAccount` get opposite treatment in a customer-managed encryption key (CMEK) policy on Claude Platform on AWS. Keep `aws:SourceArn` on both statements for `aws-external-anthropic.amazonaws.com`: all organizations share that service principal, and this condition confines it to workspaces in your organization's AWS account. Leave `aws:SourceAccount` out, since Anthropic's calls to your key include the source ARN and nothing for that condition to check.